Skeptical of any record kept by the party it describes, a developer at a 3D-printing service asks why Anthropic could not quietly edit its own list of access events.

Claude Platform's answer is the transparency log (beta) that comes with Access Transparency for eligible customers. A transparency log is a technique that makes a record tamper-evident. Entries are only ever appended. Each time the log grows, the operator signs a checkpoint, a short statement that commits to every entry so far through a Merkle tree hash. Anyone holding a checkpoint can later demand proof that the current log still contains everything it covered, unchanged and in the same order.

A removed or rewritten entry therefore cannot escape a verifier who kept a checkpoint covering that entry, so the developer must save checkpoints. Certificate Transparency and the Go module checksum database use the same technique.